# Troubleshooting: OAuth sign-in to my remote MCP server fails in Claude

Claude's OAuth client is stricter or more specific than the MCP (Model Context Protocol) authorization specification in several places. Because claude.ai, Claude Desktop, Claude mobile, Claude Code, and Cowork all run on the same connector authentication infrastructure, the checks below hold whichever of them your user has open.

**Symptom: sign-in never starts.**
Look at the status code your server returns to a request that needs authentication. Claude begins sign-in only after a `401`. A `WWW-Authenticate` header sent along with a `200` response is ignored, so a server that answers `200` and relies on that header won't trigger the flow. Change the status to `401`.

**Symptom: Claude goes to the wrong authorization server.**
Check the order of the `authorization_servers` list in your metadata. Suppose it reads:

```json
{
  "authorization_servers": [
    "https://legacy-auth.example.com",
    "https://auth.example.com"
  ]
}
```

Claude uses the first entry only, so here it uses `https://legacy-auth.example.com` and not `https://auth.example.com`. Move the server you want Claude to use to the top of the list.

**Symptom: the flow breaks when your endpoints are slow.**
Measure response times against Claude's limits. Discovery, registration, and token endpoints each get 10 seconds to respond. Refresh requests get longer, at 30 seconds. A registration endpoint that takes 12 seconds is over its limit, while a refresh request that takes 12 seconds is within its own.